`ant auth login --scope org:admin` is one of two ways to obtain the OAuth access token that the Claude API's federation rule endpoints require.

```
ant auth login --scope org:admin
```

The other way is to get the token from a workload identity federation (WIF) rule. Whichever route is taken, the token must carry the `org:admin` scope, and an Admin API key is not accepted in its place.